`ccr_role_channel_assignment_updated` is an activity type in the Compliance API activity feed, `GET /v1/compliance/activities`. It is emitted when an organization owner or admin sets or replaces the list of Slack channels that holders of an RBAC (role-based access control) role may configure for Claude in Slack. Its `role_id` field holds the tagged ID of the role whose assignment was written. `previous_channel_count` is the number of channels assigned before the write, and `channel_count` is the number assigned after it.